**Two ways to retire an environment**

The Claude API beta reference lists two operations for taking an environment out of use, each addressed by the environment's ID. Archiving leaves the environment unusable for creating new sessions, and the request for it is `POST /v1/environments/{environment_id}/archive` (Archive Environment). Deleting responds with a confirmation that the deletion took place, and it is done with `DELETE /v1/environments/{environment_id}` (Delete Environment).